**Do test runs count toward spend while I'm optimizing Claude API costs?**

Yes. Any run that exercises the model spends real API money, whatever its purpose. That covers the baseline, meaning the run that records cost and quality before you change anything, and the validation pass for each cost lever you try. Work out the expected cost ahead of time and get it approved explicitly. You have two ways to do that: approve every run individually with its estimate, or agree once on a measurement budget that covers the whole set. These costs also help decide what to test. If a lever's potential savings wouldn't repay the runs and effort needed to validate it, skip the eval cycle for that lever.